A customer success lead named Tomasz keeps a note on his desktop titled "how I read survey comments." He wants Claude to apply that method in future chats, but he has no idea how to begin.

What he needs is a Claude skill, a reusable playbook for a workflow, and he can create one through conversation. The first step is to open a new chat and state the goal plainly. Tomasz could type "I need a skill that knows how to analyze customer feedback." A colleague who prepares executive meetings might write "I want to create a skill for quarterly business reviews." If Tomasz is unsure what else belongs in the skill beyond his desktop note, he can ask Claude for guidance in the same chat. Claude then asks questions about his process and builds the skill from his answers.